Seven states track a contract or grant opportunity through its life. Watching covers one that is forecast or anticipated but not yet posted. After posting it is Reviewing while the go/no-go decision is made, then Pursuing once the decision is go and drafting is under way. Submitted records the date and confirmation. Won means post-award obligations apply, Lost includes the debrief if one was taken, and No-bid stores the reason for declining. Anthropic's grant-rfp-writer skill, in the Small Business plugin, uses these states in a single pipeline record of every opportunity ever touched.